# Decision Guide: Claude's Interactive Connectors, by Situation

Interactive connectors let connected tools open inside Claude. Anthropic expanded them on November 10, 2026 so that, where a connector supports it, the whole tool opens beside the conversation. Find the situation that matches yours.

**You want to use a tool and have nothing to ask Claude yet.** Open the connected tool directly; writing a prompt is unnecessary. Claude's help is available from the same screen once you want it.

**You return to the same tools often.** After connecting a tool from Claude's directory, you can open it from the chat or pin it to the sidebar. Pinned tools can be arranged alongside your artifacts and reached with one click from the sidebar and the + menu.

**You have photos or PDFs to change.** Adobe's connector lets you ask Claude to retouch photos, edit them and add effects. For PDFs, Claude can be asked to highlight, edit and redact.

**You have a pipeline to work through.** With HubSpot's connector, you prioritize pipeline tasks and follow-ups, then act on them in Claude.

**You are a developer weighing whether your work carries beyond Claude.** Interactive connectors run on MCP Apps, the open Model Context Protocol (MCP) extension through which an MCP server brings its own interface into AI applications. Any AI application that supports the extension can run the MCP App you build.

**You administer Claude for an organization.** When all of a connector's tools are already allowed, its new features arrive as they roll out. Restricting a connector's tools works as it did before the update.